Whether a change was tried locally, and whether all of its cells execute without errors, are the two things that a contributor to anthropics/claude-cookbooks confirms with checkboxes when opening a pull request. Alongside the checkboxes, the contributor is asked to write an account of how the changes were tested. These requests come from `.github/pull_request_template.md` in that GitHub repository, where they form the section headed Testing, placed between the Cookbook Checklist and Additional Context.